Paired with the code execution tool, the Files API handles file traffic both ways. Inbound, a developer uploads files for Claude to analyze in its sandbox container. Outbound, the developer downloads the files that code execution creates, using `GET /v1/files/{file_id}/content`. When code execution is billed by execution time, including files in the request incurs that time even if the tool is never called, because the files are preloaded onto the container.